Intent classification by a separate classifier is a routing method for Claude support chatbots whose tasks are incredibly varied. The developer creates a decision tree that passes the initial customer query through the classifier and then on to a specialized conversation. Each specialized conversation has its own set of tools and system prompts. The method has a cost to weigh: it requires an additional call to Claude, and that call can increase latency.